An engineer updates a hand-kept list of generated names in Anthropic's Rust client library, opens a pull request, and sees every check pass. She wonders whether anything actually tested her list.

It may not have. In anthropics/anthropic-sdk-rust, tests called tripwires check such lists. The repository's CLAUDE.md says a tripwire that a change of the API can set off is marked `#[ignore]`, so that it doesn't fail a pull request or a branch with an early version of the API. Its name or its module contains `tripwire`.

A dedicated script runs these tests, and CI runs that script on `synced/published` only. Contributors who change a list are told to run it themselves:

```sh
./scripts/tripwires
```